A freelance developer building a virtual property-viewing app has a room name and a visitor's name, but cannot tell where the credential for entering the call comes from or where it goes. The Android session join example in the Video SDK skill of the Zoom plugin for Claude (partner-built, in anthropics/knowledge-work-plugins) shows both ends. That credential is the token, and fetching it is the first line of the example's `joinVideoSession` function:

```kotlin
val token = tokenApi.getVideoSdkToken(sessionName, userName)
```

After the SDK is initialized and a listener is added, the stored value is passed to the join call:

```kotlin
val joinResult = videoSdk.joinSession(
  sessionName = sessionName,
  userName = userName,
  token = token
)
```

The same `sessionName` and `userName` go into both calls. Since `joinSession` receives the token as an argument, the example has it in hand beforehand.